Until Anthropic has approved a customer, that customer's Claude API requests can be refused in any workspace with Enterprise Frontier Safeguards (EFS) on. What Anthropic approves is the customer's user profile, the record that the platform creates for that customer. The process through which a platform asks Anthropic to approve that user profile for EFS is called onboarding.